**The account ID as tenant key in a Zoom Marketplace app**

A multi-tenant application serves many customers and must keep their records apart. In the Marketplace Publishing & ISV Guide of the partner-built Zoom plugin (anthropics/knowledge-work-plugins), the account ID is the value that separates them.

Storage is organized around it. The example table `zoom_installations` declares `account_id VARCHAR(255) UNIQUE NOT NULL` and indexes that column. Alongside it sit `access_token`, `refresh_token`, `token_expires_at`, `installed_at` (defaulting to `NOW()`) and a JSONB column called `settings`.

The OAuth callback is where the app learns the ID. It trades the authorization code for tokens and then uses the access token to fetch account info:

```javascript
const tokens = await exchangeCodeForTokens(code);
const accountInfo = await getAccountInfo(tokens.access_token);
```

The row is written with `INSERT ... ON CONFLICT (account_id) DO UPDATE`, so an account that already has an installation gets its tokens updated. Expiry is calculated as `Date.now() + tokens.expires_in * 1000`.

Incoming webhooks are checked against the stored installations. When an event names an account with no installation, the handler writes a log line and still returns HTTP 200. For an installed account, it dispatches on the event name and then returns 200:

```javascript
switch (event) {
  case 'meeting.started':
    await handleMeetingStarted(accountId, payload);
    break;
  case 'recording.completed':
    await handleRecordingCompleted(accountId, payload);
    break;
}
```

User IDs are a separate identifier, and they appear in API paths. The guide's example client is built for one account, creates meetings with `POST /users/{userId}/meetings` and lists users with `GET /users`. Its usage example passes `me` as the user ID:

```javascript
const client = new ZoomAPIClient('customer_account_id');
const meeting = await client.createMeeting('me', { topic: 'Team Sync' });
```